Starting a new app, changing an existing project and looking after a project's database are three separate jobs when working with Lovable's app builder, and each has its own command in Claude Code. New apps are created with `/lovable:build`. Requests for changes go through `/lovable:iterate`. Work on the Cloud Postgres database belongs to `/lovable:db`. Together these make up the three main commands of the Lovable plugin, listed in the Claude plugin marketplace.